`EnvironmentWorker` is the Python SDK class that runs inside each container in the docker-memory self-hosted sandbox demo of the anthropics/claude-quickstarts repository. One of its jobs is managing the local copy of the session's memory store, the server-held collection of memories attached to a managed-agent session. It downloads that store before any of the session's tools run, placing it at `/mnt/memory/<store-slug>` (`/mnt/memory/user-preferences` for the demo's store). On teardown it removes the memory directory.